**Q: My understanding is that `exitHandler` and the other bridge handlers in Zoom Virtual Agent are meant for cases where native code has to coordinate with the chat. Have I got that right?**

Yes. The `build-zoom-virtual-agent` skill, from the partner-built Zoom plugin for Claude in the GitHub repository anthropics/knowledge-work-plugins, says to register bridge handlers "when native orchestration is needed." It names three of them: `exitHandler`, `commonHandler` and `support_handoff`. The first two are written in camel case and the third uses an underscore. In the skill's lifecycle pattern, registering them is the fourth of six steps, after waiting for SDK readiness and before handling the conversation lifecycle and UI state.